**Q: I'm adapting the merchant agent from anthropics/commerce-agents for a small hotel, where "price" is really a nightly rate. How do I make the field rules cover that?**

Three tuples control field handling in the reference merchant agent. Fields in `protected_fields` can never be staged. Fields in `price_bearing_fields` are the ones the price cap reads. Fields in `listing_update_blocked_fields` may not be part of a free-form listing update. A domain that prices under another name, such as a nightly rate, a monthly fee or a tier price, appends to these tuples and never replaces them. For your hotel, that means keeping the existing entries and adding to them; the price cap reads your nightly-rate field once it is among the `price_bearing_fields`.